"Check your setup" is the procedure in the Enterprise Frontier Safeguards (EFS) setup guide that verifies an EFS configuration on Claude Platform. It also applies to an internal organization, meaning the separate organization that a company serving Claude to its own customers uses for its staff's work with Claude. After EFS is set up in a new workspace of that internal organization, an admin follows "Check your setup" as the verification step. EFS is in beta.